Consider a classic project with no spend in the last 30 days, in an organization that has turned on neither the Claude Enterprise Analytics API nor the Compliance API. Its ID won't be in the spend CSV export, which leaves nothing to send to the beta project tag endpoints. The project can still receive a tag: a person who is able to edit it applies the tag directly in claude.ai.